Two things become possible once a company that uses Claude through a vendor is cleared to complete setup: obtaining the data retention exemption, where the vendor's Legacy zero data retention applies, and switching on Enterprise Frontier Safeguards, a beta program that the vendor has to support. The signal to proceed is on the application's page in Anthropic's Verification Portal. Among the outcomes that the page can display after a review, the one that leads straight to setup reads **Approved** and comes with **Finish setup**.